**API keys in the Claude Code workspace**

The Claude Code workspace handles API keys differently from ordinary workspace API keys on Claude Platform. Each key in it is bound to the organization member who created it. As a result, removing that member from the organization makes the key stop working. Ordinary workspace API keys, by contrast, continue to function after a user is removed.